On stormy mornings, an island ferry operator changes its departures page every few minutes. A commuter assistant that reads this page through Claude's web fetch tool has told riders that a cancelled sailing is still running.

Caching is the likely cause. The web fetch tool stores results to improve performance and avoid redundant requests, so what it returns can lag behind the live page. The cache is managed automatically, and its behavior may change over time.

Setting `use_cache` to `false` in the Messages API tool definition bypasses the cache and fetches fresh content:

```json
{
  "tools": [
    {
      "type": "web_fetch_20260309",
      "name": "web_fetch",
      "use_cache": false
    }
  ]
}
```

The default is `true`. The parameter needs `web_fetch_20260309` or later, including `web_fetch_20260318`; Microsoft Foundry deployments hosted on Azure support only `web_fetch_20250910` and have no cache bypass. Bypassing adds latency, so reserve it for rapidly changing sources or explicit user requests for fresh content.